**Q: I assumed I could send all my customers' Claude traffic through our Google Cloud EFS project without saying who it's for. Do I really have to tell them apart?**

You do. When you offer Enterprise Frontier Safeguards (EFS, in beta) as a platform on Claude models on Google Cloud (Google managed), every end customer gets their own user profile in your Anthropic organization. End customers are the customers you serve Claude to. Each request you make for one of them carries that customer's profile ID. Traffic for customers A and B still goes through your Google Cloud project, but under separate profiles. The benefit is isolation: an issue with customer A can be kept apart from customer B and everyone else.